**The `[unsupported result type: ...]` placeholder in the TypeScript MCP client**

`[unsupported result type: ${block.type}]` is the placeholder text that the TypeScript "Build an MCP client" tutorial (TypeScript MCP SDK 2.0.0 or higher) sends to Claude in place of a Model Context Protocol (MCP) tool result block that the model cannot take, such as audio. It is the final branch of the conversion loop in `toolResultContent`. The block is replaced rather than dropped so that the model knows something was there.

```typescript
} else {
  content.push({
    type: "text",
    text: `[unsupported result type: ${block.type}]`,
  });
}
```